**Do I have to re-encode the same PDF for every Claude request?**

*We ask Claude dozens of questions a day about one product manual. I assumed base64 was the only option for a file without a URL, so we resend it each time. Is that really required?*

It isn't. The Files API exists for this situation: you upload the PDF, receive an ID, and reference that `file_id` in the `document` block of your Messages API requests. Choose it when a PDF will be used repeatedly or when you want to avoid the overhead of encoding base64 data into the request.

Check your platform first. Amazon Bedrock and the Google-managed Claude Models on Google Cloud accept base64 PDF sources only, and on Microsoft Foundry `file_id` sources need a Hosted on Anthropic deployment.